**`TypeError` when calling `MessageParam(...)` in Python**

This line worked for ages, and it crashes on version 2.0.0 of the `anthropic` Python package. Was the class deleted?

```python
message = MessageParam(role="user", content="Hello")
```

**Answer:** The name still exists. In v1, `anthropic.types.MessageParam` was a single `TypedDict`; in v2 it's a union of per-role types, as is `anthropic.types.beta.BetaMessageParam`. Annotations such as `list[MessageParam]` remain fine, but calling either name raises `TypeError`, and type checkers flag it. Use a dict:

```python
message: MessageParam = {"role": "user", "content": "Hello"}
```

Messages you already write as dict literals can stay as they are. Subclassing either union raises `TypeError` as well, so inherit from a role-specific type such as `UserMessageParam`.